**Pairing session: registering an AWS KMS key with the Python SDK**

Two engineers are adding a customer-managed encryption key (CMEK) to their Claude Platform organization. Their key lives in AWS KMS, but they are on Claude Platform itself, not Claude Platform on AWS, which has separate setup steps.

**Rui:** I've seen the **Add key** button in the Claude Console. What's the code equivalent?

**Dana:** Creating an external key with the Admin API. **Verify** has a twin too, which is the validate call. Here's the create step:

```python
import anthropic

client = anthropic.Anthropic()

external_key = client.organization.external_keys.create(
    display_name="<friendly-name>",
    geo="us",
    provider_config={"type": "aws", "kms_arn": "<key-arn>"},
)

print(f"id: {external_key.id}")
print(f"display_name: {external_key.display_name}")
```

**Rui:** So `kms_arn` gets the ARN of our key, and `display_name` is a friendly label.

**Dana:** Right. Before you run it, look at your shell. I see `ANTHROPIC_API_KEY` set.

**Rui:** I also put my access token in `ANTHROPIC_AUTH_TOKEN`.

**Dana:** With both present, the API key is the one that gets sent, by the SDK and by the `ant` CLI alike. Unset `ANTHROPIC_API_KEY` so the token is used.

**Rui:** Done. What comes back?

**Dana:** An object like this:

```json
{
  "type": "external_key",
  "id": "ekey_<id>",
  "display_name": "<friendly-name>"
}
```

**Rui:** And later I refer to the key by its ARN?

**Dana:** No, by that `id`. It's the external key ID, and the validate call and the attach call both take it. Copy it now.